A regional sales director approved saving 40 companies to a list in Common Room so that her reps could contact them again. She needs to know whether all 40 made it in, and if some didn't, why.

The roi-attribution skill in Common Room's partner-built plugin makes this report Claude's closing step. After Claude creates a segment, a named group of organizations, with `commonroom_create_segment` and adds the organizations with `commonroom_update_object` (up to 100 per call), it reports what was added and anything that was rejected. Each rejection comes with its reason.

The skill also has Claude show the segment's name and count when it asks for approval beforehand. The director can therefore compare the count she approved with the report of what was added, and read the stated reason for any organization that was rejected.